**Who decides whether an MCP request becomes a task**

An MCP client cannot choose to turn a given request into a task. It can only advertise that it supports tasks, by including `io.modelcontextprotocol/tasks` among the extensions in the capabilities sent with that request. Whether a task handle or a standard result comes back is the server's choice, made request by request. SEP-2663, the Model Context Protocol Tasks extension proposal created on 2026-04-27, calls this arrangement server-directed task creation. The proposal is a historical record, and the current specification is authoritative.